Patent filing strategy, as the invention-intake skill in Anthropic's claude-for-legal ip-legal plugin uses the term, is a practice-profile setting with four possible values. Offensive means building an assertion portfolio. Defensive means filing to protect freedom to operate. The remaining two are hybrid and licensing-revenue. The skill, which runs a first-pass screen of invention disclosures, says this strategy determines the strategic-value bar, so it sets how much strategic value an invention must show for that particular company.